**`anyio.to_thread.run_sync` and `@beta_tool` in self-hosted runner tools**

`anyio.to_thread.run_sync` is the way to run blocking work inside an async tool written for the Anthropic Python SDK's beta self-hosted environment runner, where async tools have to remain non-blocking. `@beta_tool` is the alternative: it defines a sync tool, and such a tool calls async code with `anyio.from_thread.run`. A call can be cancelled by an interrupt or by the 325 s limit. For that reason, shield anything an async tool awaits in order to clean up.